**Which scopes are able to cross organization boundaries?** *Short list, please. Claude Enterprise, multiple orgs under one parent.*

Three kinds, among the scopes an Enterprise Admin API key can hold:

1. Compliance API scopes, which on a new key reach all linked organizations only if the key is created at admin.claude.com.
2. The group scopes `read:rbac_groups` and `write:rbac_groups`, which act on groups that the parent organization owns and its linked organizations share.
3. The audit scope `read:org_audit`. A new key with it reaches only the organization it was created in, but a key with this scope can be one that reaches all linked organizations.

Most scopes stay within the organization where the key was created. "Linked organizations" means the organizations held by the same parent organization.